**Q: What does the Android side of a Flutter project need before the Zoom Video SDK will run in it?**

Two things have to be set in the Android host app, according to the Flutter setup guide in the Zoom plugin's Video SDK skill (a partner-built Claude plugin in Anthropic's knowledge-work-plugins repository on GitHub). One is the minimum Android SDK level: set `minSdk` to at least `28` in the app module. The other is runtime permissions. Add them for the camera and the microphone, plus Bluetooth connect where applicable. Camera and microphone are listed without conditions, while the Bluetooth connect permission depends on whether it applies to your app.